API key authentication permissions apply to short-term API keys on Claude Platform on AWS, which are time-limited tokens generated from AWS credentials. The principal whose credentials generated the token has to hold them. They consist of the IAM action `aws-external-anthropic:CallWithBearerToken` and the same IAM permissions required of principals that sign requests with AWS Signature Version 4 (SigV4). Two STS actions are part of that shared set: `sts:GetWebIdentityToken` and `sts:TagGetWebIdentityToken`.